# Feasibility survey: which organizations can one allowlist tool manage?

A platform team wants one tool to maintain IP allowlists across six setups, using the Claude Admin API's beta endpoints (`anthropic-beta: admin-ip-allowlist-2026-10-22`). Trial requests gave these results.

| Setup | Result | Finding |
| --- | --- | --- |
| Managed by a cloud platform | 403 or 404 | The endpoints aren't available there. |
| Formerly on Claude Enterprise | 400 `organization_type_not_supported` | This type isn't served. A Claude Console or Claude Enterprise credential is required. |
| List set by Anthropic | 403 `ip_allowlist_changes_disabled` on write | It can be read but not replaced. Contact Anthropic support. |
| Individual Claude Console account | 404 | An organization must be set up first. |
| Key created for a parent organization | 401 | The key must be created in the organization whose list it manages. |
| Tool run in a Claude sandbox with restricted network access | 403 `sandbox_egress_restricted` | Run it outside the sandbox. |

A bare status has several possible causes, so the team ruled out configuration mistakes. A 404 also follows from an absent beta header, an access token without `org:admin`, a credential of the wrong organization type, or an organization that can't use the endpoints. A 401 also covers missing, invalid and workspace-scoped credentials. A plain 403 can mean that an Enterprise Admin API key lacks the scope, or that the linked account's role can't manage the allowlist.

**Recommendation for supported organizations.** In Claude Console, the tool should use a short-lived token through WIF in place of a stored key, which is possible when its platform has an identity provider. Remaining keys go into a secrets manager, and unused ones are deleted, including Console Admin API keys that predate the tool. In Claude Enterprise, reporting components get `read:ip_allowlist`. A `write:ip_allowlist` key survives its creator's departure or role change, so it also needs a secrets manager and deletion once retired.